A note-taking app runs on phones and laptops, and each installation stores its own login tokens from the user's Claude account. Whenever a token renewal fails, the app automatically opens a fresh login. Users complain that logging back in on the laptop knocks the phone out, and then the phone does the same to the laptop.

This follows from how Sign in with Claude (beta on Claude Platform) works. Each user has at most one sign-in connection, or lasting link, with an app. A later sign-in with offline access, the permission that lets an app keep its access, ends the earlier tokens, including those on other devices. A replaced refresh token then gets `invalid_grant`.

An app that keeps tokens on each device should therefore let the user start the new sign-in. After `invalid_grant`, the note app shows a signed-out screen with a sign-in button and waits for a tap.